**Setting pass marks for a Claude ticket-routing evaluation**

A ticket router built on the Claude API reads a customer support ticket and assigns it an intent, meaning the category of help the customer wants. An evaluation script can compare each predicted intent with the known correct one and return token usage, which yields accuracy and cost per classification. Those two numbers do not say whether the router is good enough. That judgment requires thresholds and benchmarks that are clearly established.

Two sample targets show the form a threshold takes:

* **Accuracy:** 95 percent, measured out of 100 tests.
* **Cost per classification:** a 50 percent reduction on average, across 100 tests, relative to the routing method in use today.

Each target names a metric, a value and a number of tests. The cost target is relative, so it also depends on the existing method as a baseline. With such targets written down, a team can compare methods empirically, impartially and at scale, and can see which changes would bring the router closer to its requirements.

When a complex routing scenario falls short, standard prompt engineering and guardrails are not the only tools. Three further strategies are worth considering: a taxonomic hierarchy of classifiers, similarity search in a vector database to retrieve examples, and explicit handling of the edge cases you expect.

The retrieval strategy has a measured result. As detailed in Anthropic's classification recipe (https://platform.claude.com/cookbook/capabilities-classification-guide), pulling in relevant examples by similarity search has been shown to raise accuracy from 71 percent to 93 percent. That gain is large, yet 93 percent still sits below the sample 95 percent target, a gap that only a stated threshold makes visible.